A car-wash chain is about to put its appointment agent in front of real customers. In testing, one exception in the booking function ended the whole run, and a redeploy left a conversation unanswered.

The client was the simple Claude Managed Agents streaming loop in TypeScript: one `for await` over `client.beta.sessions.events.stream(session.id)`, answering each custom tool call (a request for the client's own function) as it arrives. That loop doesn't handle dropped streams or restarts, and it stops on a tool error or a failed send.

Anthropic's reference custom tool loop for Managed Agents handles these cases. It keeps each call's state from the session's own events, so it can reconnect or restart, and it retries failed sends. It needs `@anthropic-ai/sdk` 1.19.0 or later. A tool that was running when the process died runs again, so the booking function must be safe to repeat.